A job-board developer is writing instructions for an agent that will test the application form. Her draft says to fetch the latest release of the browser automation library and then repeat the test in three browser engines. Both parts clash with a cloud sandbox in Claude Managed Agents (beta), the Anthropic-managed Linux container of a `cloud` environment.

Playwright is already installed there for Python (`python3`) and Node.js, together with the Chromium build that it uses. A different Playwright version would look for a browser build that is not present, so the install line should be replaced with an instruction to use the pre-installed packages. The three-engine plan also has to shrink: Firefox and WebKit are not installed, which leaves Chromium as the pre-installed browser for the form test.